**`minimumVersion`, `requiredMinimumVersion` and `requiredMaximumVersion` in managed settings**

`minimumVersion`, placed in Claude Code managed settings, becomes an organization-wide update floor that user and project settings cannot override. It limits only which versions updates install, so it never stops Claude Code from launching. `requiredMinimumVersion` and `requiredMaximumVersion` are the managed settings that cover startup. Set them as well to make Claude Code refuse to start when its version falls outside the range they define.